Web results don't have to land in Claude's context window unfiltered. In the Claude API's web search and web fetch tools, Claude can first filter them in a code execution environment that the API sets up automatically, with no code execution entry added to the request for that purpose. This behavior is called dynamic filtering. A version rule also applies: the code execution version for `web_search_20260209`, `web_fetch_20260209` and their successors has to be at least `code_execution_20260120`.